**What `CLAUDE_CODE_TMPDIR` does and doesn't change for Bash commands**

`CLAUDE_CODE_TMPDIR`, the variable that overrides Claude Code's temp directory, always governs Claude Code's own temp files. Bash commands can see a different `$TMPDIR`. On macOS and Linux, sandboxed Bash subprocesses get a short fallback `$TMPDIR` under the system default if the override is a long path, because some tools fail when temp paths get too long. Unsandboxed Bash commands inherit your shell's `$TMPDIR` when it is set. On native Windows, if the shell leaves `$TMPDIR` unset, a Bash command that references it receives the override, or `%TEMP%` when there is no override.